Claude has been reading a smart-thermostat company's `acme/mobile` repository from Slack for weeks, and the team now wants it to fix bugs there too. A developer sends a write list that includes `acme/mobile` and is refused.

The repository still sits in the read-only list of the Bundle, the unit attached to Slack channels or workspaces that grants Claude access. In the Claude Tag API, a beta available only to Claude Enterprise organizations, an Update Bundle Repositories request that carries a single list can't add an entry covering a repository held in the other list. A move needs both lists in one request, with the repository placed in the new list and dropped from the old:

```json
{
  "repositories": ["acme/firmware", "acme/mobile"],
  "read_only_repositories": ["acme/docs"]
}
```

Each list must include every entry to keep, since omitted entries are removed.